**Am I right that `/feature-dev` drafts more than one design, each with a different priority?**

Yes. Phase 4, Architecture Design, of the Feature Development Plugin's `/feature-dev` command aims to design multiple implementation approaches with different trade-offs. Claude is directed to launch 2-3 code-architect agents in parallel and give them different focuses. The three named focuses are minimal changes, meaning the smallest change with maximum reuse; clean architecture, meaning maintainability and elegant abstractions; and pragmatic balance, which combines speed and quality.